While preparing a pull request, a game developer named Ingrid notices that git lists her personal Claude Code overrides among the files she could commit. Her colleague Sam has a file with the same name, and his never shows up.

The file is `.claude/settings.local.json`, the project local settings file that applies only to one person in one project. The difference between the two colleagues is who wrote it. Claude Code adds the file to your global git excludes the first time it writes it, which keeps it out of your commits. Sam's file was written by Claude Code. Ingrid made hers by hand in a text editor, and in that case adding it to `.gitignore` is her job. She adds this line:

```
.claude/settings.local.json
```